**How would a custom tool hand Claude a plain-text file as a document?**

*I've only done images so far. Do I base64 the text too?*

Plain text can go in as it is. Add a `document` block to the `content` list of the `tool_result`, the block that answers Claude's call, and give it a `source` whose `type` is `text` and whose `media_type` is `text/plain`:

```json
{
  "type": "tool_result",
  "tool_use_id": "toolu_01A09q90qw90lq917835lq9",
  "content": [
    { "type": "text", "text": "The weather is" },
    {
      "type": "document",
      "source": {
        "type": "text",
        "media_type": "text/plain",
        "data": "15 degrees"
      }
    }
  ]
}
```

As shown, a `text` block can share the list with the document. One exception applies in the Claude API: results for computer use and browser use member tools can't contain `document` blocks.